The `Anthropic` client class in the Anthropic Python SDK picks up Workload Identity Federation settings from the environment when it is created with empty parentheses. For an Idira Secure Workload Access (SWA) workload that runs spiffe-helper, it reads the JWT-SVID (SWA's short-lived identity token) from the file at `ANTHROPIC_IDENTITY_TOKEN_FILE`. It also reads `ANTHROPIC_FEDERATION_RULE_ID`, `ANTHROPIC_ORGANIZATION_ID`, `ANTHROPIC_SERVICE_ACCOUNT_ID`, and `ANTHROPIC_WORKSPACE_ID`. The code has to run where the workload runs.

```python
import anthropic

client = anthropic.Anthropic()

message = client.messages.create(
    model="claude-opus-5-6",
    max_tokens=1024,
    messages=[{"role": "user", "content": "Hello, Claude"}],
)
print(next(block.text for block in message.content if block.type == "text"))
```